To take a React Native Zoom Video SDK app from startup to teardown, the calls run in a recommended order. `initSdk` comes first and `addListener(EventType...)` second. The app then calls `joinSession(joinConfig)`, performs its helper operations, calls `leaveSession`, and finishes with cleanup.

```text
initSdk
  -> addListener(EventType...)
  -> joinSession(joinConfig)
  -> helper operations
  -> leaveSession
  -> cleanup
```

That ordering is the one listed in the React Native lifecycle workflow page of the Zoom plugin's video-sdk skill. The plugin is a partner-built Claude plugin for planning, building, and debugging Zoom integrations.